**Error when selecting a saved local environment**

```
Couldn’t switch environments: the Local environment isn’t available anymore.
```

Claude Desktop's Code tab displays this text when you pick a saved local environment on a device where the administrator has disabled local sessions. The same restriction blocks you from resuming earlier local sessions, with Desktop reporting that they aren't available on the device, and it makes the first configured SSH connection, if there is one, the default for new sessions. You can keep working in a cloud or SSH environment, or take the matter to your IT team.